**Explainer: two clocks on a message thread**

Two time figures attach to a message thread, the beta Claude Messages API feature that keeps a conversation on the server between requests. They answer different questions.

*How long can I expect to continue it?* Plan for 5 minutes, measured from the last response that the API stored. This is an expectation and carries no guarantee in either direction. A thread might be gone sooner. It might also last longer, because the API assigns a keep time each time it stores a response, and that time can reach 1 hour. One response may get a different allowance than the next. You have no parameter for choosing it, so an application shouldn't lean on any time beyond the 5 minutes.

*How long can the data exist?* No more than 1 hour after the thread's last use, regardless of the keep time that the API assigned. During the thread's life, the conversation, system prompt and tools sit in memory, encrypted under a server-managed key. They never reach durable storage.

Consider a thread whose last use was a response stored at 14:00. A continue request at 14:03 is within the planning window but could still fail. At 14:20 it may succeed or fail, and the application should expect expiry. By 15:00 the contents have been deleted.

The short deletion bound doesn't make the feature eligible for zero data retention (ZDR): message threads are not ZDR eligible. That status belongs to this feature alone. Turning on threads leaves your use of other ZDR-eligible Claude Platform features unaffected.